**Our test suite references a byte-limit constant from the agent toolset module in the `anthropic` Python package. We're planning the jump from 0.x to 1.x. Will `READ_MAX_BYTES` survive it?**

Not under that name. The `anthropic` Python SDK 1.x calls the constant `DEFAULT_MAX_FILE_BYTES`. It stays in the same module, `anthropic.lib.tools.agent_toolset`, so only the identifier changes:

```python
# 0.x
from anthropic.lib.tools.agent_toolset import READ_MAX_BYTES

# 1.x
from anthropic.lib.tools.agent_toolset import DEFAULT_MAX_FILE_BYTES
```

This is a breaking change, and imports of `READ_MAX_BYTES` fail once 1.x is installed. Search tests and application code alike for the old name, and update attribute-style uses such as `anthropic.lib.tools.agent_toolset.READ_MAX_BYTES` as well as the import lines.